Responsibility for an issue or a piece of documentation in the Model Context Protocol (MCP) project sits at two levels. Within one area, such as an SDK, the documentation, issues and content suggestions belong to that area's Maintainers, who are also encouraged to join in general maintenance across the MCP projects. Everything under https://github.com/modelcontextprotocol taken together, including documentation, issues and content suggestions anywhere in the project, is the responsibility of the Core Maintainers and the Lead Maintainers.